`action` is the field that identifies the kind of domain entry in the Claude Tag Activity Feed events `ccr_agent_proxy_rule_created` and `ccr_agent_proxy_rule_updated`. It has three values: `allow` for an allow entry, `deny` for a block entry, and `require_approval` for an entry that requires approval. Like the other fields of these events, it reflects the entry after the change. The Claude Tag API is in beta and available to Claude Enterprise organizations only.